`waypoints/04_protocol_operations.md` is the new file that Step 4 of Anthropic's clinical-trial-protocol skill (anthropics/healthcare repository) creates. It holds Sections 8-11 of the clinical study protocol, the operational, assessment and statistical material. Once that file is written, Step 4 concatenates all protocol sections into a second file, `waypoints/02_protocol_draft.md`, so the step leaves behind both its own four sections and a combined draft.